A routing rule in Claude for Government places people in an organization (a workspace within the tenant) when they sign in or are provisioned. After adding a new organization, and before people can use it, the tenant administrator creates such a rule on the Identity and access page so that the right people end up there. Rules are not limited to newcomers: one can also move people who already belong to another organization.